The Claude for Nonprofits plugin includes a setup stage built around security, governance, and context. In it, an organization maps where its files and records live, teaches Claude how the organization writes, and tells staff what its AI policy allows. Anthropic states that the organization's data isn't used to train its models by default.